**Scheduled tasks (Claude for Government setting)**

**Scheduled tasks** is a setting on the Claude for Government **Config** page that lets members set up tasks that Claude runs on a schedule. It is on by default and applies to Claude Desktop 2.110.0 or later and to Claude Code. Turning it off also turns off scheduling in Claude Code, such as `/loop`. Claude Desktop versions earlier than 2.110.0 ignore the setting.